After tightening the definition of "high risk" and merging it, a security lead named Ravi looks at an open pull request and finds its check unchanged. That is expected in Claude Approvals, which is in public beta for Team and Enterprise organizations. His risk question is a custom classifier, and an edit to its `def.yml` or `prompt.md` counts once it is on the default branch and ends earlier answers.

An open pull request keeps its check until its next evaluation, such as a push or a rerun. That evaluation drops the earlier answer, and the classifier can run again. To trigger it without waiting for the author to push, Ravi comments on the pull request:

```
@claude approvals rerun
```